# Logging guide: fields that explain a resumable turn afterward

With Resumable Messages (beta, header `resumption-2026-10-08`), one Claude turn can pause and continue across several responses. Logs written per response can then mislead. These entries make a turn readable later.

**Client tool calls, grouped by turn.** Record each complete `tool_use` block with the response that delivered it. The response whose `stop_reason` is `tool_use` might hold no such block, and the calls to run come from all responses of the turn, minus skipped calls. A per-turn list shows whether the application ran the right set.

**Interrupted calls, flagged only.** A turn may pause partway through a tool call. Note that it happened, but keep the logger from parsing the partial call, and never let anything execute it.

**Unfinished results from automatic resuming.** When the Claude SDK resumes turns for you, it returns the turn in its current state if your limit is reached or no token exists. Log whether `incomplete_content` is present, since an incomplete block lands there, and don't treat empty `content` as a logging fault.

**Errors during resuming.** If one of the SDK's resuming requests fails, the call surfaces that error and gives no token. Log it as a restart, because the turn must begin again.

**Token counts.** For an automatically resumed turn, `usage` is the turn's total. When several models served the turn, it reflects just the final model, so store `usage.iterations` too, which includes each of them.